**What there is to know about refusals on Claude Platform**

A refusal is a response in which a Claude model declines a request. Fallback means getting an answer from a different model after that happens. A developer who handles refusals in a Claude API application has several separate questions to settle, and the Claude Platform documentation on refusals and fallback gives each one its own reference page.

The first question is what a refusal looks like. The "Refusal responses" reference lists the fields that a refusal carries and explains when it arrives. It also covers how a refusal appears in four particular settings: batches, threads, compaction and Managed Agents.

Next comes the kind of refusal. Refusals carry a refusal category, which takes one of several values. "Refusal categories" goes through those values and gives three things for each: what it covers, which models return it, and how an application should handle it.

The third question is who can answer instead. "Fallback models" names the models that are able to take over a refused request. It also describes what has to change in the request when one of them does, so the choice of model and the edits to the request are documented together.

A fourth reference, "Fallback with fast mode", deals with speed. It states which speed a fallback attempt runs at and what to set for each way of falling back: server-side fallback, client-side fallback, and a retry that you write yourself.